**Is there a way to manage my Neon projects from Claude instead of clicking around?**

Yes. The Claude marketplace on claude.com lists a Neon connector, and its purpose is to let you manage Neon projects directly through Claude. You describe what you want in natural language commands, and Claude carries out the request through the connector's tools. The listing's tagline is "Postgres, Object Storage, Managed Better Auth, and more". The work it describes includes running SQL, inspecting table schemas, creating branches, applying migrations and searching the Neon docs. You connect it with OAuth, and the listing advises reviewing and authorizing every action before it is executed.